**Sharing a Claude plugin by URL**

Some authors want to hand a Claude plugin to particular people by sending a link. A Git repository can serve that purpose as a marketplace of your own. Recipients who work in the terminal add it from the Claude Code command line, and those on claude.ai open their plugins page and select **Add > Add marketplace**. Having the URL is what lets a person add it. To set this up, the author lists the plugin in the repository's `marketplace.json`.